**Q: My understanding is that a Gmail auth error only costs the business pulse its Watch List, and the rest still gets delivered. Correct?**

Correct. The business-pulse skill in Anthropic's small-business plugin instructs Claude to keep composing the pulse (its business briefing) without the Watch List section, record the failure in the appendix, and leave every other section unaffected. The skill's gotchas file gives this as the good pattern:

```
Claude: [Gmail auth error]
        → continues pulse without Watch List section
        → appendix: "Gmail — auth error; Watch List unavailable this run"
        → all other sections unaffected
```

The reasoning is that the pulse still delivers value this way, and the owner is informed rather than alarmed.